Right after an upgrade from 0.16.0, the grading-feedback agents at a coding bootcamp stop getting answers from the model. The developer opens the logs of the gateway that relays those calls and finds it refusing every request that asks for the reply piece by piece.

This is a known case in self-hosted Claude Managed Agents. When you upgrade from 0.16.0 or earlier, model calls from the new release can fail if an `anthropic-messages` model gateway rejects streaming.

The gateway itself can stay as it is, because a server setting covers the case. Set `inference.gateway.streaming` to `false` in the new release's settings. A team that knows about its gateway's limit in advance can put that value in the new release's files before the upgrade, while the old release keeps running.